**`errorType()` and `stop_details` in the Anthropic Java SDK**

`errorType()` is a method on `AnthropicServiceException` that the Anthropic Java SDK added in version 2.19.0 (2026-03-31). `stop_details` is a structured field on message responses, added in version 2.20.0 (2026-04-01). A later release, 3.27.0 (2026-12-22), changed `stopDetails()` on beta messages to return the `BetaStopDetails` union. With that union, a refusal's category is read like this:

```java
message.stopDetails().flatMap(BetaStopDetails::refusal).flatMap(BetaRefusalStopDetails::category)
```